The events of a beta Managed Agents session can be read either as a list or as a stream, and the Anthropic TypeScript SDK gives each form its own GET endpoint and return type. Streaming uses the path `/v1/sessions/{session_id}/events/stream`, produces `BetaManagedAgentsStreamSessionEvents`, and is called as `client.beta.sessions.events.stream`. Listing uses the shorter path `/v1/sessions/{session_id}/events`, produces `BetaManagedAgentsSessionEventsPageCursor`, and is called as `client.beta.sessions.events.list`.

```
// GET /v1/sessions/{session_id}/events/stream
client.beta.sessions.events.stream(sessionID, { ...params })

// GET /v1/sessions/{session_id}/events
client.beta.sessions.events.list(sessionID, { ...params })
```